`claude-fable-5-2` selects Claude Fable 5.2, the current Fable. Among the models that any customer can call, it is Anthropic's most capable, and its intended jobs are demanding reasoning and long-horizon agentic work. It is a second step in model selection: most workloads should begin on Claude Opus 5.6. A move to Claude Fable 5.2 is warranted when evaluations on Claude Opus 5.6, run at higher effort, still fall short.